**I'm new to tiered teaching. If the `k12-lesson-differentiation` skill gives me just one teacher plan for a science lesson, how do all three levels fit into it?**

Rule R1 of the skill's science reference, in anthropics/k12-teacher-skills, organizes the plan by lesson phase. Phases in which all students work together are written once; these are Launch Phenomenon, Sensemaking Discussion and Synthesis. Phases in which students work independently show all three tiers (Below, At and Above) in stacked labeled blocks. Those independent phases are the Investigation and the explanation task, also called the CER (claim, evidence, reasoning) task.

The plan is a single document, and you can use it instead of your original lesson or alongside it.